# Timeline: Video Subscriptions Across a Zoom Video SDK Session on Windows

The Zoom plugin's Windows Video SDK skill (anthropics/knowledge-work-plugins) flags one rule as critical: video subscription must be event-driven and manual. The application subscribes and unsubscribes in response to four SDK callbacks. The sequence below uses the Canvas API, in which the SDK draws a user's video into a window handle given to `subscribeWithView`.

**You join the session: `onSessionJoin`.** This is where the application subscribes to self video. One way is to fetch the session, then your own user, then your canvas:

```cpp
IZoomVideoSDKSession* session = sdk->getSessionInfo();
IZoomVideoSDKUser* myself = session->getMyself();
IZoomVideoSDKCanvas* canvas = myself->GetVideoCanvas();
canvas->subscribeWithView(selfVideoHwnd, aspect, resolution);
```

**Another participant arrives: `onUserJoin`.** New remote users are subscribed here, and the skill recommends the Canvas API for them. The callback receives an `IVideoSDKVector<IZoomVideoSDKUser*>` list, which the application iterates:

```cpp
for (int i = 0; i < userList->GetCount(); i++) {
    IZoomVideoSDKUser* user = userList->GetItem(i);
    IZoomVideoSDKCanvas* canvas = user->GetVideoCanvas();
    canvas->subscribeWithView(userVideoHwnd, aspect, resolution);
}
```

The skill's complete pattern also compares each user against `getMyself()` in this callback, so that only remote users are subscribed.

**Video turns on or off: `onUserVideoStatusChanged`.** A change in video status is the cue to re-subscribe.

**A participant departs: `onUserLeave`.** The application unsubscribes from that user and cleans up. With the Canvas API, the unsubscribe call is `canvas->unSubscribeWithView(hwnd)`.

In summary, the skill assigns self subscription to `onSessionJoin`, remote subscription to `onUserJoin`, re-subscription to `onUserVideoStatusChanged`, and cleanup to `onUserLeave`.